**What is Workflow Builder for GoHighLevel, and where do I find it?**

Workflow Builder for GoHighLevel is a plugin listed in the Claude marketplace, and its page has an "Add to Claude" link. Its listing describes three main jobs. The plugin explains in plain words what your GoHighLevel automations do, it finds mistakes in them before customers do, and it turns a simple description into a ready workflow. Those descriptions are the listing's own claims about the plugin. The package consists of one connector, Makebox Ghl, and eight skills, among them explain-automations for explanations, audit-automation for mistake checks and design-automation for building new workflows.